**Q: Why would an agent that isn't a coding assistant produce code as its output?**

Anthropic's answer, in its September 29, 2025 article, is that the Claude Agent SDK excels at code generation and that code has properties agents benefit from. It describes code as "precise, composable, and infinitely reusable," which makes it an ideal output for agents that need to perform complex operations reliably. Anthropic therefore advises developers to ask a specific question while building an agent: "which tasks would benefit from being expressed as code?" According to Anthropic, the answer to that question often unlocks significant capabilities.